The front desk at Ngozi's dental practice is moving to a different floor. As office manager, she has asked a contractor to take a phone number off the old reception's Zoom Phone common area and attach it to the new one through the API.

The job takes two permissions, one for each direction. The Zoom plugin's granular scopes reference in the anthropics/knowledge-work-plugins repository maps endpoints to OAuth scopes, the permission strings an app requests. According to it, "Unassign phone numbers from common area" uses a delete scope, and "Assign phone numbers to a common area" uses a write scope:

```
phone:delete:common_area_number:admin
phone:delete:common_area_number:master
phone:write:common_area_number:admin
phone:write:common_area_number:master
```

Both are named `common_area_number`, which is distinct from the plain `common_area` scopes, and each is listed with an `:admin` and a `:master` ending.